`modelcontextprotocol.io/related-task` is the `_meta` key that ties a message to a task, the tracked state of a wrapped request, in Model Context Protocol (MCP) proposal SEP-1686 (Tasks, created 2025-10-20). All requests, notifications and responses related to a task MUST include it, set to an object whose `taskId` matches the task:

```json
"_meta": {
  "modelcontextprotocol.io/related-task": {
    "taskId": "786512e2-9e0d-44bd-8f29-789f320fe840"
  }
}
```

An elicitation that a task-augmented tool call depends on, for example, MUST share that tool call's task ID. SEP-1686 is a historical record of the experimental tasks feature in the `2025-11-25` specification.